Nadia, a platform engineer, asks Claude Code to switch clusters with `kubectl`, and the command fails when it tries to save changes to a file outside her project.

With Claude Code's sandbox on, commands can by default write to places such as the working directory, the per-user temp directory, and directories added through `--add-dir`, `/add-dir` or `permissions.additionalDirectories`. The `sandbox.filesystem.allowWrite` setting extends that set, and it is meant for exactly this case: a subprocess like `kubectl` or a build tool that must write outside the project. Nadia adds `~/.kube` to it.

She should keep the list narrow. Directories on `$PATH`, system configuration and shell startup files don't belong in `allowWrite`, because code written to them can later run outside the sandbox.